A newsletter tool submits article summaries to Claude in bulk, then sleeps for a fixed two hours before it looks for output. Some runs finish far sooner, and a slow one could outlast the timer. The operator also wants a success count in the log.

Polling replaces the guess. With the Message Batches API, which processes requests asynchronously, the Java SDK code asks for the batch's state at intervals until it has ended:

```java
while (!batch.processingStatus().equals(MessageBatch.ProcessingStatus.ENDED)) {
    Thread.sleep(60_000);
    batch = client.messages().batches().retrieve(batch.id());
}
System.out.println("Succeeded: " + batch.requestCounts().succeeded());
```

Here `batch` is the `MessageBatch` returned at creation. Each pass waits a minute and reassigns `batch` from `retrieve`, so the condition tests a fresh status. After the loop, `requestCounts().succeeded()` gives the number of requests that succeeded.